`chatSessionRetentionDays` and `coworkSessionRetentionDays` changed in Claude Desktop v6.28899.2 (2026-11-19) for third-party (3P) deployments. Soon after updating, the app could permanently delete idle chats, together with their artifacts, and Cowork tasks that older versions had kept. Administrators who wanted to keep them had to act before updating: set all three retention periods to 3650 days in the configuration that sets them.